**I use Claude Code and have a lot of Snowflake work coming up. Is there anything that hands those requests over to Cortex Code so I don't have to do it myself?**

Yes. The Claude plugin marketplace on claude.com lists a plugin called Snowflake Cortex Code, and that handoff is its purpose. The listing describes it this way: "Automatically route Snowflake prompts from Claude Code to Cortex Code for execution." In practice, you write the Snowflake prompt in Claude Code, the plugin routes it automatically, and Cortex Code is the tool that executes it.